When an agent in Claude Managed Agents has become read-only and can't be named in a new session, while sessions created from it earlier carry on working, that is the archived state. The effect falls on future use: work in progress continues, and session creation against that agent ID is closed off. An agent reaches this state through the archive operation, a `POST` request to `/v1/agents/{id}/archive`.